A contractor named Mei has just been handed a tangled payments module to restructure. The client keeps its coding conventions in Qodo, and Mei would like the ones that bear on her task brought in before she changes anything.

The Qodo Standards plugin in the Claude marketplace includes a skill for this, called `qodo-get-rules`. It retrieves and applies Qodo coding rules relevant to four kinds of work: implementation, planning, refactoring or code review. Mei's restructuring job counts as refactoring, so it falls within that list. The skill's description names phrases on which it should be used: "get rules", "load qodo rules" and "relevant standards". With the plugin added to Claude, Mei can word her request with one of them, for example:

```
load qodo rules
```